**Computer use runs without a sandbox**

Computer use on Claude Team and Enterprise plans lets Claude take screenshots and work in the apps a member approves, and Anthropic attaches a warning to the beta. There is no sandbox, meaning no isolating layer, between Claude and the member's apps. Anthropic also cautions that what is on screen could lead Claude to take unintended actions.